**Admin features in Anthropic Ruby SDK 2.19.0**

Connectors, Connector Requests and Connector Request Blocks were added to the Admin API in Anthropic Ruby SDK 2.19.0, which was released on 2026-12-09. That version also added support for two operations on the IP allowlist: reading it and replacing it. Claude Tag Bundles gained endpoints as well, covering their repositories and their plugins.